Message content, meaning your prompts and Claude's responses, is the part of a HIPAA-ready Claude API exchange where patient-specific information belongs when you use structured outputs or tools with `strict: true`. There it is protected under HIPAA safeguards. The JSON schema definition that accompanies the request is handled differently, since it is compiled and cached separately without the same protections, so it must contain no protected health information (PHI).